**Questions and answers: availability of the Messages API tool loop with thinking**

*What pattern is this?*
The Claude Messages API is given a conversation and replies with Claude's next message. If that message calls a tool, a single answer needs a pair of requests, and your code assembles the second one out of the first response. The response's `stop_reason` steers the process: `tool_use` asks for another request carrying the tool's result, `end_turn` finishes the loop, and other stop reasons exist as well.

*Is it beta anywhere?*
Anthropic lists it as stable on each supported platform:

- Claude API
- Amazon Bedrock
- Amazon Bedrock (bedrock-runtime)
- Claude Platform on AWS
- Claude Models on Google Cloud (Anthropic managed)
- Claude Models on Google Cloud (Google managed)
- Microsoft Foundry

*What is its ZDR status?*
It is listed as eligible for ZDR (zero data retention), and restrictions apply to Covered Models.

*Which models are supported?*
Twenty model IDs are listed, grouped here by name:

- Fable: `claude-fable-5-2`, `claude-fable-5-1`, `claude-fable-5`
- Mythos: `claude-mythos-5-2`, `claude-mythos-5-1`, `claude-mythos-5`, `claude-mythos-preview`
- Opus: `claude-opus-5-6`, `claude-opus-5-5`, `claude-opus-5`, `claude-opus-4-8`, `claude-opus-4-7`, `claude-opus-4-6`, `claude-opus-4-5-20251101`
- Sonnet: `claude-sonnet-5-6`, `claude-sonnet-5-5`, `claude-sonnet-5`, `claude-sonnet-4-6`
- Haiku: `claude-haiku-5-5`, `claude-haiku-4-5-20251001`

*Do any of the IDs carry a date?*
Two do: `claude-haiku-4-5-20251001` and `claude-opus-4-5-20251101`. The remaining eighteen are written without a date suffix.